Marketing Brain - SaaS, eCommerce & Sales is a Claude marketplace plugin from Poptin that covers twelve topics, according to its listing. They are SEO (search engine optimization), content strategy, social media, growth hacks, positioning, lead generation, email automation, ecommerce CRO (conversion rate optimization), SaaS onboarding, retention, live chat and sales proposals. SaaS stands for software as a service.